# Code review: launch scripts for Claude Code 2.1.248

A teammate submitted two shell snippets and an agent change that use options added in Claude Code 2.1.248 (August 27, 2026).

```bash
# Snippet 1: meant to run the test suite with project settings applied
claude --restricted

# Snippet 2: start a runner
claude self-hosted-runner
```

**Comment on snippet 1: the flag conflicts with the stated goal.** As introduced, `--restricted` removed the built-in tools that run commands or code, along with `WebFetch`, unless they were named in `--tools`. Running tests needs such a tool, so name it in `--tools` or drop the flag. The flag also ignored user, project and local settings files, so the project settings will not apply. Two more effects belong in the script's comment: file tools were kept inside the working directory, and `bypassPermissions` was refused. If an environment variable suits the script better, this form is equivalent:

```bash
CLAUDE_CODE_RESTRICTED=1 claude
```

**Comment on snippet 2: pick a label.** Without an override, a self-hosted runner registers with its hostname as the label. To choose a clearer one, pass the flag, or set `SELF_HOSTED_RUNNER_CLIENT_LABEL`:

```bash
claude self-hosted-runner --client-label nightly-tests
```

**Comment on the agent change.** The commit sets `experimental.cacheTtl` to `"30m"` in an agent's frontmatter. This key sets a per-agent prompt cache time to live (TTL), and its values in 2.1.248 were `"5m"` and `"1h"`. Choose one of those. Confirm as well that no subagent TTL setting is configured, because the frontmatter value was used only in the absence of one.